Riders of a bike-share service report damage with phone photos. The developer assumed that pictures too large for the model would bounce, yet Claude answers them without complaint.

This is the default behavior of the Claude Messages API. An image block can carry a `transformations` object whose `oversized_image` key takes one of two values. `"downsize"` lets Claude shrink an oversized image automatically, and omitting the field means the same thing. `"error"` rejects the request with a 400 `invalid_request_error` if the image would be resized.

The bike-share requests set nothing, so they get `"downsize"`. To have a photo refused, opt in on its block:

```json
{
  "type": "image",
  "source": { "type": "base64", "media_type": "image/png", "data": "..." },
  "transformations": { "oversized_image": "error" }
}
```

Hard limits, such as 8,000 px on the longest side, are separate rejections under either value.